**`allowed_callers` for a slow tool**

The `allowed_callers` field of a tool definition on the Claude Messages API can keep Claude's code from calling the tool through programmatic tool calling. Set it as shown, or leave the field out:

```json
{ "allowed_callers": ["direct"] }
```

Claude then calls the tool directly. A direct call can be async: the application answers with a `tool_result` whose `status` is `"running"` and sends the outcome later. A call from Claude's code can't be async, and the code waits only about 4 minutes for its result.